**Q: Can Cowork's telemetry tell me which files Claude opened? Also, our in-house plugin shows up under some generic name instead of its real one.**

Both depend on whether content capture, set with the `otlpContentCapture` device policy, includes tool details. Claude Cowork's OpenTelemetry events, available on Team and Enterprise plans, record the folders users connect to a session and which skills and plugins Claude uses.

The individual file paths that Claude reads, modifies, or otherwise touches, including files accessed through MCPs, appear only when content capture includes tool details. Without tool details, skills and plugins that don't come from Anthropic are listed under a placeholder name, which explains the generic label on your in-house plugin.